**General HTTP errors on Retrieve Message Batch results**

The Claude API's general HTTP errors apply to every method, and Retrieve Message Batch results (`GET /v1/messages/batches/{message_batch_id}/results`) is no exception. This endpoint, which streams a Message Batch's results as a `.jsonl` file, has its own three codes with status 400 (`claude_code_key_creator_not_member`, `cmek_key_disabled`, `organization_on_hold`), but those do not cover every failure. A call to it can return any of those three or one of the general HTTP errors.